**Background jobs that hold up an objective**

Owen trains small forecasting models for a logistics firm. He gives Claude Code an objective, Claude launches a background training job, and then everything waits on it. After one job hung for an entire afternoon, he started a kitchen timer to remind himself to prod the session.

The `/goal` command, which sets that objective, gained its own check in Claude Code 2.1.234 (August 17, 2026). When background tasks keep a goal waiting for 30+ minutes, Claude began checking in on them instead of waiting indefinitely.

Some of Owen's jobs are expected to run for hours, and he doesn't want check-ins on those. For such sessions he opts out with an environment variable set before launching Claude Code:

```bash
export CLAUDE_CODE_GOAL_CHECKIN_MINUTES=0
```